**Does `"ctrl+s"` save the file or appear as text?**

The answer depends on which member carries the string. Sent through one member, `"ctrl+s"` is a key combination to press, as are `"alt+Tab"` and `"Return"`; that member can fire between 1 and 100 times via `repeat`, once if unspecified. Sent through the other, the characters are entered literally wherever keyboard focus is. In Claude API computer use with `computer_toolset_20260801`, both read the `text` field: the pressing member is `key` and the literal-text member is `type`.